**Our model can't do forced tool use. How do we still limit tool calls?**

I maintain a Claude API service on a model that lacks forced tool use. I was planning on `tool_choice` type `tool` so we'd never get a batch of calls. What are my options?

**Answer:** Type `tool` won't work there, and neither will `any`: Claude models without forced tool use return a 400 error for both. Use `auto` with parallel calls disabled as your `tool_choice`:

```json
{"type": "auto", "disable_parallel_tool_use": true}
```

This prevents batches, but the guarantee is looser than the one you planned for. With `any` or `tool`, the flag means exactly one tool call. With `auto`, it means at most one, so Claude may reply in plain text and call nothing. Plan a branch for that case.